**Our sync job only ever manages the write list. Last night it logged this against a Claude Tag Bundle:**

```text
repositories: an entry would raise read-only access that the bundle grants; send `read_only_repositories` too; `details.repositories` lists each one
```

**Who's at fault?**

That text is the `repository_read_only` error, status `400`, from the Claude Tag API (beta, Claude Enterprise only). Your job sent `repositories`, the write access list, by itself, and an entry that it added covers a repository that the Bundle holds as read-only.

Decide what access you want. If those repositories should become writable, send `repositories` and `read_only_repositories` together in the update. If they should remain read-only, take the entries named in `error.details.repositories` out of your list and send it again.